Is the default effort setting worth keeping for every workload? In one set of Anthropic measurements, no benefit from it could be detected. Stepping down to `medium`, a cheaper level of the Claude Platform effort control, left accuracy where the default had it. The model was Claude Fable 5, and the four benchmarks were GDPval, BrowseComp, DeepWideSearch and WideSearch. Many benchmarks in Anthropic's cost measurements are public, so check the pattern on your own workload.